It's January, and Priya, who owns a small event-planning studio, needs to know how much she paid each freelance florist and photographer last year. Her ledger isn't connected to Claude, and she isn't sure which report to download.

Anthropic's small-business plugin includes the tax-season-organizer skill, whose year-end path deals with contractor payments and the 1099 payee list for US federal tax. When a connector is unavailable, its CSV fallback names the ledger exports that Claude should request for that path. If Priya keeps her books in Xero, she exports either the 1099 report or a Payable Invoice Summary by contact. If she uses Zoho Books, she exports the Payments Made report by vendor.

These reports are organized around who was paid, which is what a payee list is built from. The plugin assists with the workflow but does not provide tax advice.